The incident ticket at a wholesale bakery is about to be closed. An old email forwarded to a supplier contained the credential for the bakery's order-planning integration, and the credential has since been swapped out. The engineer reviewing the ticket asks whether anything is left.

One step is. The integration is a research preview MCP tunnel in Claude Enterprise, which links Claude to the bakery's MCP servers, and its page in **Organization settings > Tunnels** shows a **Beta token**. When that token could be exposed, an Owner (Owner or Primary Owner) does two things:

1. Rotates the token, since it has no **Revoke**. Tunnel clients that use it disconnect.
2. Contacts the organization's Anthropic account team.

The ticket stays open until the Owner has made that contact. The bakery also follows any other leak case that applies, such as an exposed Tunnels API key, cluster, host or Owner's account.